A video-captioning product runs self-hosted Claude Managed Agents with `egress.mode: closed` on a Kubernetes cluster that has both IPv4 and IPv6. Its sandbox pods, which run the agent's tools, won't start. The `worker` log shows `refusing to start: this pod can still reach` and then `2606:4700:4700::1111`.

That message comes from a startup check, which stops a sandbox that can connect to an address that should be blocked. Two common causes deserve a look.

One is enforcement. The network plugin has to enforce policies for the IP version of the logged address, and IPv6 counts. Since the address here is IPv6, that is the version to examine.

The other is a rule of your own. A network policy or host firewall rule may be opening the address, in which case sandboxes must be excluded from it. Sandbox pods carry the label `anthropic.com/role: sandbox`.